**Artifacts that walk through a change**

An artifact in Claude Code, a web page published to claude.ai on Pro, Max, Ultra, Team, and Enterprise plans, can walk reviewers through a change. It renders a diff or a design change with annotations beside the relevant lines, which lets reviewers read your reasoning next to the code. Ask for it in plain language:

```text
Make an artifact that walks through this PR. Render the diff with margin annotations and color-code findings by severity.
```